One unplanned PDF can dominate the token cost of a Claude API request. A research paper of 500 kB runs to around 125,000 tokens, about fifty times the roughly 2,500 tokens of an average 10 kB webpage, and you pay standard token rates for fetched content that enters the context. The protection against fetching something that large by accident is the web fetch tool's `max_content_tokens` parameter, set to a limit that matches your budget and needs.